**Can my Claude Code mod flip the permission mode by writing to the engine's state values? I heard 2.1.333 exposed them for that.**

No, those values are for reading only. Claude Code 2.1.333 added read-only `$.state` values for mods, the plugin code that works through calls on `$`. They sit under `plugin: "engine"` and cover the following:

- the permission mode and the permission rules
- MCP servers
- terminal focus
- the loaded plugins

A mod can therefore look up which permission mode is active, or see which plugins have loaded, and adjust its own behavior to match. Because the values are read-only, they give a mod no way to change the mode, the rules or anything else on that list.